A Fable limit reset, which gives back usage spent on Fable models, comes with the Claude Fable 5.2 launch offer for Pro plans and standard seats on Team plans. These subscribers get one, in addition to their week of included Fable models. Paid billing must have been in place before November 9, 2026 at 10:00 am PT; for a Team seat, that means the organization's billing, and the seat holder must have joined the organization by then too. The reset expires on November 16, 2026 at 11:59 pm PT.